# Troubleshooting the Threat-Model Step of the Vulnerability Detection Agent

These entries apply to the Claude Cookbook vulnerability detection agent (April 22, 2026), which runs a two-turn `ClaudeSDKClient` session from the Claude Agent SDK for Python on `claude-opus-4-7`. The bootstrap turn drafts a threat model of `canary.c`, a C practice target; the interview turn refines it with the application owner's answers.

## No `THREAT_MODEL.md` after the first turn

This is expected. The bootstrap prompt says not to write any files yet, and in the sample run that turn only read `canary.c` and produced a printed draft. The file appeared in the target directory during the interview turn, when the agent called the built-in Write tool.

## No `THREAT_MODEL.md` after the second turn

The recipe fails loudly in this case (`TARGET_DIR` is the target folder):

```python
tm_path = TARGET_DIR / "THREAT_MODEL.md"
if not tm_path.exists():
    raise RuntimeError("interview agent did not write THREAT_MODEL.md; check the trace above")
threat_model = tm_path.read_text()
```

Inspect the tool trace, and compare your options with the recipe's `allowed_tools=["Read", "Write", "Edit"]` and `permission_mode="acceptEdits"`.

## A likelihood cell says "unknown"

An unknown rating in the draft can mark something code does not reveal. In the sample run, `claude-opus-4-7` marked T6, the unvalidated handling of the `argv[1]` path, as unknown because it hinges on how privileged the invoker is. The interview prompt asks the agent to update likelihood and impact from the owner's answers.

## Checking the shape of section 4

The schema given in the bootstrap prompt defines the threats table with this header:

```
| id | threat | surface | asset | impact | likelihood |
```

The sample draft held seven rows, T1 to T7, and pointed code-level bugs to locations such as canary.c:8-9 for the heap overflow.